**A key gives access, and the plugin supplies the know-how**

Darnell runs IT for a nonprofit. He has a Linear API key ready for Claude and plans to type out a long note explaining how Linear requests are built, which staff would paste into a thread whenever they want a ticket filed.

Claude Tag has a ready-made answer: the Linear plugin from Anthropic's plugin marketplace. The Linear connector holds Claude's credential and calls Linear's HTTP API, and it should be paired with the plugin so that Claude knows how to call that API.

Darnell can get the plugin in one of two ways. If the Linear connect form under **Organization settings > Claude Tag > Claude's connectors** offers to include the Linear plugin, he leaves that box selected. If it makes no such offer, he adds the plugin on Claude Tag's **Skills and plugins** tab.